A Claude Security project that moved from the earlier version to the new experience brought part of its data along. Findings, the vulnerabilities Claude reported, came with their status, and dismissed or fixed findings kept their note. The owner, members and sharing also came where possible. Five things weren't copied: scan history, the scan schedule, links to fix pull requests, the date a finding was first found, and who dismissed it. Claude Security is in beta on Enterprise plans.